**Getting a specific JSON shape from Claude with a tool definition**

When you want Claude's output to follow a particular JSON structure, one way is to describe that structure as the input of a tool. The model produces a tool's `input` in the shape given by its `input_schema` and returns it in a `tool_use` content block. This means the `tools` parameter of the Claude Messages API is not limited to workflows that execute client-side functions, though it supports those too; it also works as a general means of obtaining JSON in a chosen shape.